`context_window.used_percentage` in Claude Code's status line JSON expresses `total_input_tokens` as a percentage. In a local session, the base of that percentage is your auto-compact window when auto-compact is on, and `context_window_size` when auto-compact is off. The definition changed over time: before Claude Code v2.1.336, the field was a percentage of `context_window_size`. It may also be `null` early in the session.